To follow day-by-day review volume, for example how many pull requests Claude Code Review handled on each day of a chosen week or month, select that time range at claude.ai/analytics/code-review. The daily count of reviewed pull requests for the period appears in the dashboard section titled "PRs reviewed by Code Review".